**Pre-launch checklist for streaming refusals on Claude Platform**

Run through this list before you ship an app that streams Claude's responses. It covers streaming refusals, which are streams that a safety classifier stops for a possible policy violation.

**1. Confirm that the topic applies.** It does if the app has any of these behaviors:

- It displays text while the text is still arriving.
- It acts on partial output, such as a tool call, before the response ends.
- It continues a conversation after a stream stopped early.
- It follows the events of a Managed Agents session.

**2. Cover every platform that you deploy on.** Streaming refusals are stable on the Claude API, Claude Platform on AWS, Amazon Bedrock, Amazon Bedrock (bedrock-runtime), Microsoft Foundry, and both the Anthropic managed and Google managed versions of Claude Models on Google Cloud. In the Messages API they are always on.

**3. Hold tools that change anything.** A tool call can stream in full and still be followed by a refusal. Read the stop reason first, and only then run a tool that writes, sends or deletes.

**4. Write your own notice.** The `stop_details` object has a `category` field and an `explanation` field, and each can be `null`. An interface that shows only `explanation` may have nothing to display, so keep a default message ready.

**5. Clean both the screen and the history.** On a refusal, put your message in place of the partial text and drop the declined turn from the conversation. If that turn remains, the same model goes on refusing the requests that follow.